Someone who wants fresh piano sight-reading material, matched to a player anywhere between first lessons and intermediate, can have Claude produce it on request through a marketplace plugin. Six levels are available to choose from. The output is engraved music in a printable PDF, accompanied by playback. The plugin that does this is called Sight Reading, and it appears in the Claude marketplace.